A Compliance Access Key goes in `x-api-key` when you call the Access Transparency transparency log (beta), and it must hold the `read:compliance_activities` scope. Add the `anthropic-version` header as well. The call works only when the Compliance API is enabled for your organization. This is the identical key and scope that reads the Activity Feed.

```bash
curl --fail-with-body -sS \
  "https://api.anthropic.com/v1/compliance/transparency_log/checkpoint" \
  -H "x-api-key: $ANTHROPIC_COMPLIANCE_ACCESS_KEY" \
  -H "anthropic-version: 2026-10-21"
```